`channelId`, in the HubSpot staging reference of the canva-creator skill (Anthropic's small-business plugin), is the HubSpot Social account ID sent when creating a social post. It is not the platform name. Claude retrieves the connected accounts with this call:

```
GET /marketing/v3/social/channels
```

It then matches an account by `type`, which is `INSTAGRAM`, `FACEBOOK`, `TWITTER` or `LINKEDIN`, and uses that account's `id` field as the `channelId`.